**Get Token Usage By Dimension**

`GET /v1/organizations/analytics/usage`, called Get Token Usage By Dimension, is a beta Claude API endpoint that reports an organization's token usage over a date range, broken out by dimension. Its results cover all usage, including usage that cannot be attributed to a seat user. Callers authenticate with an API key that has the `read:analytics` scope or with an Admin API key. Organizations with HIPAA readiness enabled cannot use the endpoint, and their API requests return a 400 error.

```
GET /v1/organizations/analytics/usage?starting_at=2026-03-01T00:00:00Z&group_by[]=model
```